`org_cowork_remote_enabled` is the Claude Compliance API activity type recorded when running Cowork in the cloud is enabled for an organization, which allows members to run Cowork sessions in Anthropic-hosted remote environments. Its counterpart, `org_cowork_remote_disabled`, is recorded when the feature is disabled and members can no longer run sessions there. `GET /v1/compliance/activities` accepts both names in its `activity_types[]` filter.